**I've been gluing "You are a coding assistant" onto the front of the user's question string in Python. Is that how it's supposed to be done with Claude?**

The two belong in separate arguments. With the Anthropic Python SDK, the role text goes in `system` and the user's question goes in `messages`. Here it is with Claude Opus 5.6:

```python
import anthropic

client = anthropic.Anthropic()

message = client.messages.create(
    model="claude-opus-5-6",
    max_tokens=1024,
    system="You are a helpful coding assistant specializing in Python.",
    messages=[
        {"role": "user", "content": "How do I sort a list of dictionaries by key?"}
    ],
)

print(message.content)
```

The `system` value is the system prompt, where a role focuses Claude's behavior and tone. The call returns a message, and `message.content` holds the reply that the last line prints.